**Q: I only have `build-report-lite.mjs` from the claude-api skill, not the full builder. What should I check before sharing the eval report, and why might a whole column be empty?**

The lite report has a short checklist. Open `report.html`, confirm that the header's variant count and case count match what you ran, and confirm that every per-variant column shows numbers.

A blank column has two possible causes. One is that the runner's `grade` output isn't in the `{metric_id: number}` dict form, which maps each metric id to a numeric score. The other is that every rep (repeated run of a case) had a non-ok `status`. Look at both fields in the runner's output, fix the cause, and rebuild. Checks on charts, diff drawers and transcript cards apply to the full viewer only.